The monitoring dashboard at a company that makes research-notebook software shows two recurring failures against the Claude API. A nightly job that fetches the newest list of qualifying customers gets a 404 error, and a job that flags a customer as qualifying gets a 403 error. An on-call developer opens a ticket to repair both.

Whether anything is broken depends on how the company's customers join Enterprise Frontier Safeguards (EFS). At this company, customers apply to Anthropic directly. A platform in that arrangement doesn't get the EFS eligibility list and doesn't mark customers as eligible. The 404 error on the newest list version and the 403 error on a mark are therefore expected, and neither needs a fix. The developer can close the ticket and retire both jobs.